A personal assistant arranges household help for a busy family. Before adding anything new to Claude, she wants to know exactly what it can do today for home jobs.

Taskrabbit Booking Assistance, the Taskrabbit MCP connector on the Claude marketplace, states its scope directly. Its currently supported capabilities include three things across Taskrabbit's range of home services. The first is availability checks, which tell her whether a service is available in the user's location. The second is location-based pricing, so the figures are local ones. The third is scoping conversations, in which Claude asks questions about details such as room count and space type to understand the user's needs.

These capabilities cover the planning part of her work. For the booking step, when a service is available, Claude connects the user with a booking link after surfacing the local pricing.